The Anthropic Human Review setting controls whether a small Anthropic team can review what automated safety monitoring finds, and turning it off in a workspace has side effects on other features. App Attest doesn't work in that workspace. Claude Managed Agents dreams stop, because dreams run in no workspace with review off. Claude Managed Agents sessions can also stop, and this applies to existing sessions as well as new ones.